**Phase 0 (Discover) of the On-Call Kit**

Discover is the first setup phase of Anthropic's On-Call Kit (anthropics/oncall-kit). In it, Claude enumerates the connections attached to the incident channel and probes read access on each one. The output is `STACK.md`, the file that maps each abstract capability, such as "metrics", to the team's real tool, such as Grafana. The phase ends at a gate: a human confirms the capability map before setup moves on.